How can a Claude Enterprise MCP tunnel be full of certificate authorities (CAs) after only its second cluster is deployed? A tunnel accepts no more than two CAs, and both places are taken if each cluster contributed one. The cause is the setup token. Whenever a cluster or host gets its own install of the tunnel stack with a setup token, that install adds a CA to the tunnel. A team that plans several clusters can therefore count the installs that use a setup token against the limit of two.